**Questions and answers: "Unapproved permissions requested" and the Claude Slack app for Claude Tag**

*Is Claude the one sending this message?*
No. **Unapproved permissions requested** is Slack's message, not a Claude reply.

*Where does it show up?*
It has two locations. One is the consent screen that follows **Add to Slack**. The other, in workspaces that require admin approval for apps, is the Claude entry under **Settings & administration** → **Manage apps** → **App requests**, where it is the pending status.

*I'm a workspace admin and I approved Claude already. Why am I seeing it?*
The set of permissions the Claude app requests has changed since that approval, and Slack requires a new approval for whatever was added. An earlier approval doesn't exempt you.

*How do I know what I'm agreeing to?*
Slack's consent screen lists each added permission for review before you approve. The approval covers only the Claude app already installed in your workspace.

*What clears it?*
A Slack workspace admin picks either route: approve the Claude request under **App requests**, or open Claude for Slack (claude.com/claude-for-slack), click **Add to Slack** and approve the consent screen. The two grant identical permissions, and you don't uninstall first for either one.

*How can I confirm that it worked?*
Send `@Claude connect`, the message that asks Claude Tag for a pairing code to link the workspace to a Claude organization. After a successful approval, the code comes back with no mention of the installation.

*I did get a code earlier, with a footnote saying the install "is out of date". Is that related?*
Yes. Claude sometimes issues the code anyway and adds that footnote. Reinstalling over the existing app and approving the consent screen removes it.